Hannah organizes virtual conferences and asks her developer for a separate live feed of every person in a Zoom webinar, the audience included, so that she can measure who spoke and for how long. The developer should not promise that for the audience. The zoom-rtms skill in the partner-built Zoom plugin (anthropics/knowledge-work-plugins) carries a warning about Zoom Realtime Media Streams (RTMS), the service that delivers live meeting and webinar media to a backend. For Zoom Webinars it says: "Only **panelist** streams are confirmed available. Attendee streams may not be individual."

The wording leaves the attendee case uncertain. It does not say attendee streams are absent, and it does not confirm that each attendee arrives separately. Hannah's feature can be planned around the panelists, whose streams are confirmed available, while per-attendee feeds remain unconfirmed in the skill.